**Worked example: a short-term token for an afternoon with Claude Opus 4.8**

A developer wants to try Claude Opus 4.8 through Claude in Amazon Bedrock, the Messages API on the `bedrock-mantle` endpoint, using the Anthropic Python SDK and a bearer token. A bearer token lets a caller skip signing requests with AWS credentials.

She begins with the account. It must be an AWS account with Amazon Bedrock model access enabled for the model she intends to call. She has not installed the AWS CLI and leaves it that way, as it is an optional aid for credential management.

Next come permissions. A short-term token will act as the IAM identity that generates it, so she asks her administrator to confirm that her identity has two actions: `bedrock-mantle:CallWithBearerToken` and `bedrock-mantle:CreateInference`. A long-term token would need the same pair on its IAM user.

She then generates the token. The Amazon Bedrock console can produce both the short-term and the long-term type, while AWS's token generator libraries are a second route for short-term tokens. She uses the console, in the region she plans to call, because a short-term token is good only in the region where it was made.

Finally she hands the token to the SDK through an environment variable:

```bash
export AWS_BEARER_TOKEN_BEDROCK="<token>"
```

The token serves her for up to 12 hours, or less if the AWS session that generated it ends sooner.